**Can I load the client assertion once at startup?**

*Python back end, Sign in with Claude. I planned to read the JWT into a module-level variable when the process boots. Any problem?*

Read it each time you need it. The client assertion, the JWT from your identity provider that authenticates your app to `auth.claude.com`, is short-lived, and the file holding it rotates. Anthropic's Python example for Sign in with Claude (currently in beta) takes the file's path from the `CLIENT_ASSERTION_FILE` environment variable and reopens the file on every call:

```python
import os
from pathlib import Path


def client_assertion() -> str:
    return Path(os.environ["CLIENT_ASSERTION_FILE"]).read_text().strip()
```

Note that the variable contains the path to the file, not the token itself.